**Q: We already run a Kubernetes cluster. Can the claude-quickstarts OpenShell demo for Claude Managed Agents move onto it unchanged, or onto microVMs?**

It can't move unchanged. The NVIDIA OpenShell self-hosted sandbox demo is built for OpenShell's Docker driver, which runs sandboxes as containers on the gateway's own host, and it has only been run there. OpenShell's Kubernetes and MicroVM drivers both require changes to the demo.

Two differences matter. First, both drivers use `/sandbox` as the working directory rather than the `WORKDIR` set in the image. Second, a cluster pulls the sandbox image from a registry, whereas the demo's `start.sh` builds the image on the host.